**Prompt caches are per-model**

A prompt cache on the Claude API belongs to one model. Prompt caching stores an already-processed prefix server-side so later calls can reuse it, but that reuse does not carry across models. Routing a turn of an ongoing conversation to a different model string resets the cache, even if the system prompt, tools and messages are unchanged. Switching models mid-conversation is therefore one of the common cache-breakers to avoid when maximizing hit rate.